A nurse on a short break opens a store's chat assistant and writes that she needs shoes she can stand in for twelve hours. She has little time for a long interview about her preferences.

The shopping agent in Anthropic's `anthropics/commerce-agents` repository, which a business embeds in its app for customers, has a skill for requests like hers, called `search-discovery`. The skill states its goal in one sentence: "Turn the need the customer described into a few options and a recommendation, in as few turns as the request allows." The output therefore has two parts, a small set of options and a recommendation among them. The number of turns is bounded by the request itself, so a message that already carries enough to search on should lead to options without extra rounds of conversation.